Keeping a sandbox's network access narrow while still letting the user's current task go ahead is the aim when an agent meets `policy_denied` in NVIDIA OpenShell. The agent's part is to write the smallest proposal that permits the task. Approving or rejecting it belongs to the developer, and the agent is instructed "do not try to bypass policy." These instructions come from the OpenShell Policy Advisor guide, `policy_advisor.md`, as of v0.1.2.